**Matching a memory need to a Managed Agents tool**

Suppose an agent's stored memories would work better reorganized, or there are extra transcripts it should learn from. For either case, Anthropic's "Agents that remember" workshop points to the batch job called Dreaming, which writes a new store of distilled memories. If the need is more immediate, with state that must survive from one Claude Managed Agents session to the next right now, the workshop's advice is a memory store, a persistent filesystem shared across sessions.